`publish_workflow` and `unpublish_workflow` are a pair of tools in the n8n plugin for Claude, the marketplace plugin that lets users talk to their n8n instance directly from Claude. The first publishes an n8n workflow and the second unpublishes one. Both appear in the tool list of the plugin's listing at claude.com/marketplace/plugins/n8n.

```
publish_workflow
unpublish_workflow
```